When a Claude Code result disappoints, the diagnostic question is whether the model did not know enough or did not try hard enough. Too little trying and too much trying both point to the effort level, the dial for how many resources the model spends. Only if adjusting that dial fails, and a more capable model than the current one exists, is the evidence pointing to missing knowledge or capability. At that stage the fix is a model change.